**Unblocking a payroll library's review bot**

Chiara's review bot for a payroll library freezes for minutes whenever it runs the test suite. Async tools on the Claude API fit: her loop answers the custom call at once with a running result, Claude can call the wait tool, and the outcome follows as a late result. With the latest Python SDK, the final request looks like this:

```python
import anthropic

client = anthropic.Anthropic()

response = client.messages.create(
    model="claude-opus-5-6",
    max_tokens=1024,
    tools=[
        {
            "name": "run_tests",
            "description": "Run the test suite of one package. A run takes minutes.",
            "input_schema": {
                "type": "object",
                "properties": {"package": {"type": "string"}},
                "required": ["package"],
            },
        },
        {"type": "wait_20261101", "name": "wait"},
    ],
    messages=[
        {"role": "user", "content": "Test the tax package and tell me what failed."},
        {"role": "assistant", "content": [
            {"type": "tool_use", "id": "toolu_01", "name": "run_tests",
             "input": {"package": "tax"}},
        ]},
        {"role": "user", "content": [
            {"type": "tool_result", "tool_use_id": "toolu_01",
             "content": "Started job 12. The tests are still running.",
             "status": "running"},
        ]},
        {"role": "assistant", "content": [
            {"type": "text", "text": "The tests are running."},
            {"type": "tool_use", "id": "toolu_02", "name": "wait", "input": {}},
        ]},
        {"role": "user", "content": [
            {"type": "tool_result", "tool_use_id": "toolu_02",
             "content": "A result arrived."},
            {"type": "tool_result", "tool_use_id": "toolu_01",
             "content": "227 passed, 1 failed: test_login"},
        ]},
    ],
)
```

The last `user` message goes out when the tests finish. It answers `toolu_02` and delivers the outcome for `toolu_01` without a `status`, since a final result needs none. Nothing more may be sent for `toolu_01` afterward.